**Q: Came back from lunch and Claude Code says my pull request watch "has stalled". Will it pick up again if I just leave it alone?**

Leaving it alone ends it. A watch is Claude's ongoing work on a pull request under `/ship` or `/steward`, and a message containing `has stalled` means Claude is no longer checking. If the session stays idle, the watch ends within an hour. Read the message for the words `Fix that first`. If they are there, fix the error shown above the message. To restart the watch, type the command that the message gives you at the Claude Code prompt, such as:

```text
/steward 41
```